"Which permission do you need on this key?" The IT administrator at a farming cooperative won't hand over a credential until she has an exact answer, and the developer asking for it only knows that his script must read the log of what happened in the cooperative's Claude organization.

That log is the Activity Feed of the Compliance API, and reading it requires one scope: `read:compliance_activities`. The scope can sit on either of two credential types, a Compliance Access Key or an Admin API key. The Compliance API also has to be enabled for the organization.

With the scope in place, the key goes in the `x-api-key` header:

```bash
curl --fail-with-body -sS -G \
  "https://api.anthropic.com/v1/compliance/activities" \
  -H "x-api-key: $ANTHROPIC_COMPLIANCE_ACCESS_KEY" \
  -H "anthropic-version: 2026-10-21" \
  --data-urlencode "limit=5000"
```

The same scope covers both ways of consuming the feed, whether the script queries time windows or follows cursors.